Between site visits, the founder of a small cleaning company logs in to his books, his CRM and his calendar one after another, trying to work out how things stand. He usually gives up before the third login.

What he wants is business-pulse, a skill in the Claude Small Business plugin. It produces a single page covering cash, the sales trend, the pipeline, this week's calendar, and the one thing that most needs him. It uses all connectors, which are the links between Claude and the tools it reads from.

To get it, he needs a Pro, Max, Ultra, Team or Enterprise plan. In Claude on the web or the desktop app he selects Customize, then Plugins, opens Discover, selects Small Business, then Add, and connects his tools when asked. Typing `/` in the chat bar lists the skills, and he picks business-pulse.